An apply of your setup file repairs a Google Cloud Storage bucket for Enterprise Frontier Safeguards (EFS, in beta) customer-owned storage when the cause is changed grants or settings. Use the same values as before, and check that the plan destroys nothing. The apply has one gap: it doesn't restore a custom role that was deleted. For that case, run the following within 7 days:

```bash
gcloud iam roles undelete
```